**Choosing a format for a picture you want Claude to see**

Before sharing a picture with Claude, check which format the file is saved in. Claude takes image uploads in four formats, so the file should be one of these:

- WebP
- GIF
- PNG
- JPEG

If the picture is already saved in one of those, its format is supported for upload to Claude.